# Troubleshooting: a Claude Science result opens as text

**Symptom.** You have added Claude Science in Claude and selected a result in Claude's answer, but you see text where you expected an interactive viewer, the panel for exploring scientific results beside the chat.

Four situations each have their own fix.

**You are on a phone or tablet.** These devices show a picture of the result or its text. Open the same chat on a computer to explore the result.

**The result is an animation.** When an animation appears as text in your own chat, reload the page.

**The file is larger than 10 MB.** Ask Claude to send a smaller file. With a genome file, for example, you can request one region of the genome instead of the whole thing.

**Your account is on a Team or Enterprise plan.** Ask an Owner of your organization to confirm that **Artifacts** is on. The setting is in **Organization settings > Artifacts**, at https://claude.ai/admin-settings/artifacts.

| Situation | Who acts | Action |
| - | - | - |
| Phone or tablet | You | Switch to a computer |
| Animation in your own chat | You | Reload the page |
| File over 10 MB | You, through Claude | Request a smaller file |
| Team or Enterprise plan | An Owner | Check that **Artifacts** is on |